# Design Note: Who Owns the Tool Implementations in a Claude Application?

**Context.** Our application gives Claude access to several outside services. Each tool Claude can call needs an implementation that somebody creates and keeps working. This note records how Model Context Protocol (MCP) settles that question of ownership.

**What MCP decides.** At its core, MCP is about who does the work of creating and maintaining tool implementations. Under MCP, that work belongs to the author of an MCP Server, a specialized server that acts as the interface to an outside service. Tools are one of three things such a server contains, alongside prompts and resources. Our own server connects to it as an MCP Client.

**Possible authors.** MCP Server authorship is open to anyone, which leaves three candidates for each service we integrate:

1. *The service provider.* Providers often create official MCP implementations that carry tools for their own services. As an illustration, AWS might release an official MCP Server with tools for its various services.
2. *Another developer.* Since anyone can write an MCP Server implementation, someone other than the provider may have built one.
3. *Our team.* We can create our own MCP Server to wrap access to any service we need to integrate with.

**Decision.** Where an MCP Server written by someone else covers a service, we connect to it. For a service that has none, we write an MCP Server ourselves and accept ownership of its tool implementations.

**Expected benefit.** For every service covered by an existing MCP Server, we gain a sophisticated integration without building and maintaining all of its code. Claude keeps the power of tool use, and our development overhead is much lower.